The last error, the time of that error and the time of the last success for a beta telemetry destination gained a new location on 2026-12-15. Release 0.2.0 of the Anthropic Terraform provider deprecated `last_error`, `last_error_at` and `last_success_at` directly under `delivery_health`, although they kept their values in that release. Their replacement was the read-only `delivery_health.traces`, containing the same three names, on `anthropic_beta_telemetry_destination` and on both of its data sources.